**A feedback dialog that stopped working after an interruption (older Claude Code)**

On older Claude Code releases, an interruption could break an open feedback dialog. If a Remote Control **Stop** or an urgent cross-session message came in while the dialog was showing, each later attempt to send ended in `Couldn't send feedback`. Closing the dialog, reopening it, and sending again gets the report through on affected versions. The behavior applied to Claude Code versions earlier than v2.1.281.